Shopping by Supraise, a Claude marketplace plugin for shopping across major US retailers, provides 12 tools:

- `create_cart`
- `create_checkout`
- `create_surprise_plan`
- `get_account`
- `get_cart`
- `get_checkout`
- `get_product`
- `lookup_catalog`
- `search_catalog`
- `search_orders`
- `update_cart`
- `update_checkout`

The plugin lets Claude search for products, build carts, track orders and set up gifts, with review and payment always taking place on supraise.com.